**Q: Are there hard limits past which a single agent stops being viable? I'd heard Anthropic publishes fixed cutoffs.**

Anthropic publishes signals, and it says they are not fixed. Its January 23, 2026 article "Building multi-agent systems: When and how to use them" lists three signs that a single agent has been outgrown: the agent approaches its context limits, it manages too many tools, or its work splits into parallelizable subtasks, meaning independent pieces that can run at the same time.

The article then qualifies them: "These thresholds will shift as models improve. Current limits represent practical guidelines, not fundamental constraints." A figure such as the 15-20+ tools it mentions is a guideline from the time of writing.